The `transcript_read_server_busy` 429 from the Compliance API's local session messages endpoint is resolved by waiting and retrying. Wait the seconds given in `retry-after`, then send the identical request, with the same `page` value or none if it had none. Repeat if the error returns. Without a `retry-after` header, back off exponentially, starting at 1 second and doubling up to 60 seconds. If it recurs across runs, contact your Anthropic representative and include the `request-id` response header.